Handling tool search failures in the Claude API takes two separate checks, because the failures arrive by different routes. If the search itself breaks during execution, the response has status 200, and the error sits in the body, within the `tool_search_tool_result` block. If the request was built wrongly, the API doesn't process it at all. That happens when no tool is left undeferred, or when a `tool_reference` to a discovered tool has no matching definition. This second route is an HTTP 400 whose error type is `invalid_request_error`.